**Blocking from a `PostToolBatch` hook**

A Claude Code `PostToolBatch` hook, which runs after a batch of tool calls resolves, stops the agentic loop before the next model call by returning `decision: "block"` or `continue: false`. The blocking message comes from the JSON `reason` or `stopReason`, or from stderr on exit 2. You see it as a warning in the transcript. It also stays in the conversation, so Claude sees it when the conversation continues.

```json
{
  "decision": "block",
  "reason": "Review these results before continuing."
}
```